**Two meters on one request: tokens and execution time**

The Claude API's code execution tool lets Claude run Bash commands and work with files in a sandboxed container hosted by Anthropic. A request that uses it can accrue cost on two separate meters. The first counts input and output tokens, as on any Messages API request. The second counts execution time, and the platform tracks it apart from tokens.

Whether the second meter runs depends on the other tools in the request. If the request includes `web_search_20260209` or `web_fetch_20260209`, or a later version of either, code execution adds nothing to the token cost. If neither is present, execution time is billed under these rules:

- The minimum is 5 minutes of execution time.
- The first 1,550 hours each month are free, counted per organization.
- Hours past that allowance cost $0.05 USD per hour, per container.

One rule is easy to miss. The time meter does not always wait for Claude to call the tool. When a time-billed request includes files, those files are preloaded onto the container, so execution time is billed even if Claude answers in plain text and runs nothing.

The response reports code execution activity inside `usage`. Token counts sit at the top level of that object, and a nested `server_tool_use` object holds the code execution count:

```json
{
  "usage": {
    "input_tokens": 105,
    "output_tokens": 239,
    "server_tool_use": {
      "code_execution_requests": 1
    }
  }
}
```

An application that records only `input_tokens` and `output_tokens` sees the first meter and nothing about code execution. Logging `server_tool_use` as well shows which responses involved the tool.